The Claude Cowork scheduler, which runs tasks on their own without being invoked by hand, was a bigger unlock than the call-prep skill itself, according to Travis Bryant, Head of US Mid-Market GTM (go-to-market) at Anthropic. His explanation concerns memory: "Once prep stops being a slash command I have to remember and starts running on its own, I stop forgetting it."